**Letting Claude work during a slow call: which features you keep**

If Claude is to continue while a custom tool runs for minutes, you give up batch processing and compaction on demand. You accept limits on the `thread` field and server-side fallback, and also on programmatic tool calling, the MCP connector and server tools, whose own calls must never be deferred. You keep structured outputs, the advisor tool, context editing, threshold compaction, prompt caching, token counting, earlier thinking blocks and mid-conversation tool changes. Forcing a tool call remains possible when the model and thinking setting permit it. These are the trade-offs of async tools on the Claude Messages API.